**The Compliance API has remote session endpoints, so surely every Claude Code cloud session is in there?**

Only some of them are. A Claude Code cloud session is one that runs on cloud infrastructure instead of the user's machine, and Anthropic's Compliance API generally does not include usage from these sessions.

The remote session endpoints return a Claude Code cloud session under a single condition: the session belongs to a project in the new projects experience. A cloud session outside such a project is not returned. If a developer tells you they ran Claude Code in the cloud and you can't find the session, first check whether it was part of a project in the new projects experience.